Only two developers maintain the Claude-based assistant at an event ticketing startup. To move faster, each merges their own instruction folders after a quick reread. One such folder, for reissuing tickets, includes a shell script that the other developer has never opened.

The folder is an Agent Skill: `SKILL.md` plus bundled files. In the create-and-review stage of the enterprise lifecycle, approval depends on three things. First comes a security review that follows the review checklist, which includes reading all directory content, running scripts in a sandboxed environment, and searching for hardcoded credentials and network calls. Second is an evaluation suite, required before approval. Third is separation of duties: whoever authored a Skill should not also be its reviewer.

With two developers, the arrangement is simple. The one who did not write the reissuing Skill performs its review.